Older helper names in the Zoom Meeting SDK for Android have been kept while new parallel interfaces appear beside them, and interfaces for `AI Companion`, `smart summary` and `avatar` have been newly added. Both developments are flagged as drift signals, or signs of API change to watch, by the Android Reference Map. That map is a reference file of the Zoom plugin, a partner-built Claude plugin for Zoom integrations found in the anthropics/knowledge-work-plugins repository on GitHub.